**Is there a way to search my earlier prompts in Claude Code? I wrote a long, detailed one a while back and I don't want to retype it or step through everything one entry at a time.**

Use **Ctrl + R**, which starts a reverse search through your prompt history in Claude Code. It searches the prompts you have entered, so it suits the case where you remember part of the wording of the one you want. The ↑ and ↓ arrow keys also move through prompt history, but they scroll instead of searching. Because Claude Code shortcuts aren't identical in every terminal and IDE, press `?` during a session to confirm the binding.